**Q: CData Connect AI tool names?**

The Claude marketplace listing for CData Connect AI, a managed MCP (Model Context Protocol) platform that connects Claude to 350+ enterprise data sources, names twelve tools. In the order listed, they are:

- `getTables`
- `getSchemas`
- `getProcedures`
- `getProcedureParameters`
- `getPrimaryKeys`
- `getIndexes`
- `getImportedKeys`
- `getExportedKeys`
- `getColumns`
- `getCatalogs`
- `execData`
- `queryData`

Ten of the twelve names begin with `get`. The remaining two, `execData` and `queryData`, end in `Data`. The listing gives the tools by name only, without parameters or individual descriptions.